Complex automations on GitHub can take Claude's results as validated JSON. The conversion into GitHub Action outputs happens automatically, so the JSON results are available in that form without a manual step. The name for this is structured outputs, one of the features of Claude Code Action, the general-purpose Claude Code action for pull requests and issues.